**"We never edit history, so why is reasoning dropped?"**

Three side effects are worth checking when a team using Claude Mythos 5.1 or Claude Haiku 5.5 asks this. Does the application render its system prompt afresh for each request? Can a plugin add tools partway through a session? Are messages converted into internal types and back in a way that loses detail? Any of these alters what the Claude API was sent before, which no longer agrees with the `signature` on later `thinking` blocks and therefore fails preserved thinking.